The `customer-inquiry-intake` skill in Anthropic's Claude for Manufacturing plugin (repository anthropics/claude-plugins-official) reads a customer's request for quotation (RFQ) and drafts questions about what is missing. When the customer answers one, the skill treats the answer as new source material. It re-enters at step 2, extraction, and gets its own source reference like any other input. The gaps register then shrinks, and step 6 re-scores the bid/no-bid recommendation on the fuller picture. The answer counts as a revision of the existing inquiry, never as a new one, and it uses the same mechanism as a revised RFQ.